**If I go to the trouble of writing four times as many test cases for my Claude API eval, how much sharper does it get? I have 25 now, scored pass or fail, two runs apiece.**

About twice as sharp. For a pass-rate, the noise floor (the half-width of the paired-difference 95% CI) is roughly `1/sqrt(n·R)`, where n is the number of cases and R is the number of reps per case. Your 25 cases at 2 reps give a floor near ±14 points. Growing to 100 cases at the same 2 reps brings it to about ±7 points. The square root is why quadrupling the cases only halves the noise. Both figures are approximations.